**Reports and comparisons built on current sources with Claude Sonnet 5.5**

When a user requests a comparison or a report, the result should draw on up-to-date material, yet Claude Sonnet 5.5 sometimes writes from what it learned in training. Provided the model has a search tool, two sentences can counter this. One covers specifics that may have changed, and the other covers researched work:

```text
Use the search tool to check specifics that may have changed since your training, such as what is allowed, required, or charged, even when you feel confident. For researched work such as a report or a comparison, gather current sources rather than writing from your training knowledge.
```

They belong in the system prompt.